When an OpenShell sandbox blocks a network request and `policy_denied` appears in the response or the logs, the agent has written instructions for what to do next. NVIDIA wrote them as part of OpenShell, and the anthropics/claude-quickstarts repository carries the v0.1.2 version without changes, under the Apache License 2.0. The directory is `managed-agents/self-hosted-sandboxes/openshell-policy/sandbox/openshell-skills/`, and the file is `policy_advisor.md`, titled "OpenShell Policy Advisor".